Last month, Oren's team wrote project notes for their coding assistant by hand. Since then the repository has gained new directories and a different test setup, and he wonders whether the automatic generator is only for projects that have no notes at all.

It also works on projects that already have them. In Claude Code, the notes live in a CLAUDE.md file, and the `/init` command is what generates a starter version. According to Anthropic's November 2025 guide to CLAUDE.md files, running `/init` on a project with an existing CLAUDE.md makes Claude review the current file and suggest improvements based on what it learns from exploring the codebase.

Oren opens a session in the repository and runs the command:

```
cd your-project
claude
/init
```

He can then compare the suggested improvements with how his team works today.